Paging through a Claude Enterprise organization's Connectors (remote MCP servers added for members) relies on an opaque token that the Claude API returns with the results. A 200 response from `GET /v1/organizations/connectors` is a JSON object holding just two fields at its top level. The connector objects sit in the array named `data`, and the token, which goes into the following request's `page` parameter, is `next_page`. This beta endpoint is not offered to Claude Console organizations or to organizations with HIPAA readiness enabled.